`anthropic.BetaSessionNewParamsAgentUnion` fills the `Agent` field of a new Claude Managed Agents session in Go. Its `OfBetaManagedAgentsAgent` variant holds a pointer to `anthropic.BetaManagedAgentsAgentParams`, which names both an ID and a version, so the session runs on precisely that version. In Go SDK 2.16.0 and earlier the field is called `OfBetaManagedAgentsAgents`.

```go
Agent: anthropic.BetaSessionNewParamsAgentUnion{
    OfBetaManagedAgentsAgent: &anthropic.BetaManagedAgentsAgentParams{
        ID:      agent.ID,
        Version: anthropic.Int(agent.Version),
    },
},
```